**Why `xargs` and shell-syntax commands need permission**

A read-only Bash command with `$` or brackets in it needs either the app's permission or a `Bash` allow rule when it runs in an Agent SDK app or in Claude Code GitHub Actions. Similarly, `rm` or `sed` started by `xargs` leads to a permission prompt, or a refusal in `claude -p`, even if rules like these exist:

```
Bash(rm *)
Bash(sed *)
```

Both behaviors are breaking Bash permission changes that Anthropic shipped in Claude Code 2.1.347.